The transparency log for Access Transparency on Claude Platform is a tamper-evident record of an organization's Access Transparency events. It is in beta, which means its endpoints and response shapes can change during the beta period. The log is a part of Access Transparency, a feature available to eligible customers. Once Access Transparency is enabled for an organization, Anthropic maintains a log for it.